**The "Claude for Government" email sender**

**Claude for Government** is the sender name shown on emails that Anthropic sends to administrators of the Claude for Government product. These messages cover service incidents and product updates. They are sent from the same address that is used for emailed sign-in links.